`/theme` in Claude Code gained support for named custom themes in version 2.1.118 (April 23, 2026). Users could create themes and switch between them from that command. As an alternative, they could hand-edit the JSON files in `~/.claude/themes/`. Plugins were able to distribute themes too, by shipping them in a `themes/` directory.